**Q: I found a policy statement called `DenyAnyoneOutsideMyOrgAndAWS` on our AWS account, and none of us wrote it. Does it affect EFS customer-owned storage?**

It does. That statement is part of `ManagedAccountResourceControlPolicy`, a resource control policy (RCP) that applies to accounts created with **Sign up for AWS (new)**. Such an account belongs to an AWS organization whose policies AWS manages, which explains why nobody on your team authored it.

The statement denies principals outside the organization, so the policy-exception step of customer-owned storage in Enterprise Frontier Safeguards (EFS, in beta) applies to you: Anthropic has to assume IAM roles in your account from `804820989669`. Before trying to change the policy, read [Managed policies for your organization](https://docs.aws.amazon.com/accounts/latest/reference/scps-and-rcps-for-projects.html) in AWS's documentation.